An agent that needs to learn an entire API without documentation can do so when entity types, properties and supported actions are published in machine-parseable form, which is the job of a data contract. Alongside it sit a behavior contract, covering states, transitions, preconditions and required safety properties, and an authorization contract that denies by default, approves by scope and keeps each denial as a pending decision for a human to approve and hot-load into the policy engine. These three contracts define every capability in Datadog's Temper.